**`/v1/compliance/apps/sessions/local`**

`/v1/compliance/apps/sessions/local` is the Compliance API path for Cowork and Claude Code sessions that run on users' machines. It arrived on August 11, 2026, in beta for Claude Enterprise organizations, with three calls:

```
GET /v1/compliance/apps/sessions/local
GET /v1/compliance/apps/sessions/local/{session_id}
GET /v1/compliance/apps/sessions/local/{session_id}/messages
```

In order, these list sessions across the organization, retrieve one session's metadata, and return that session's transcript. All three use the organization's existing Compliance Access Key and the `read:compliance_user_data` scope. The session endpoints left beta for Cowork and Claude Code sessions on August 26, 2026.